`ListToolsRequestSchema` and `CallToolRequestSchema` are the two MCP TypeScript SDK handlers behind the `reply` tool of a two-way Claude Code channel. The first advertises `reply` with two required strings, `chat_id` and `text`. The second sends the message, returns `sent`, and throws for any other tool name. Here `send()` is the server's own outbound function.

```ts
mcp.setRequestHandler(ListToolsRequestSchema, async () => ({
  tools: [{
    name: 'reply',
    description: 'Send a message back over this channel',
    inputSchema: {
      type: 'object',
      properties: {
        chat_id: { type: 'string', description: 'The conversation to reply in' },
        text: { type: 'string', description: 'The message to send' },
      },
      required: ['chat_id', 'text'],
    },
  }],
}))
```

Channels are a research preview, which Team and Enterprise organizations must explicitly enable.